A lab-equipment ordering agent streams replies, calls tools and returns orders in a fixed JSON format. Its developer finds refusals for which no backup model ever ran.

Server-side fallback, a Claude API beta (header `server-side-fallback-2026-07-01`), retries refused requests on another model, but some refusals get no retry. Reading `stop_details` and `usage.iterations` helps to find the cause, and three candidates fit this agent:

- **Excluded category.** Some refusal categories are never retried by server-side fallback.
- **Schema.** A request that uses structured outputs or strict tool use gets no fallback in certain cases, though not in all.
- **Open tool call.** A refusal that arrives while a tool-use block is open in a stream isn't retried.

In the streaming case, the developer retries the request from the client and redeems the fallback credit.